**Extended thinking with tool use in Claude**

Extended thinking is the Claude feature that exposes the model's step-by-step thinking before it gives a final answer. It can be combined with tool use, where a Messages API request lists tools that Claude may call. Together, the two show how Claude decides which tools to use and how it interprets the results those tools return. On Claude Sonnet 5.5 the reasoning text is readable only when the request sets `display` to `"summarized"` in the `thinking` parameter, because the default on that model returns thinking blocks with empty text.